A redirect handler written for the Claude Platform OAuth beta touches two specifications. The authorization code flow it takes part in, the token endpoint where the code is exchanged, and the error responses it may receive follow OAuth 2.0, which is RFC 6749 (the error `user_profile_already_linked` is not part of that standard). Each redirect reaching the handler also identifies the issuing authorization server through an `iss` parameter. That parameter belongs to RFC 9207, authorization server issuer identification.